**Q: Headline results from the Copy.ai case study?**

Anthropic's Claude Platform case study on Copy.ai, a go-to-market AI platform that uses Claude to help marketing teams generate content, listed four results. Three of them are numbers: a 4x increase in content output, a 75% reduction in content creation costs, and 40% of content generation powered by Claude. The fourth was qualitative and came without a figure: improved brand voice consistency across content. The 40% number describes the share of content generation that Claude powered, while the 4x and 75% numbers describe changes in output and cost.